Reading data from several organizations in one Claude for Government tenant takes a key with tenant scope. For usage and estimated cost across organizations, the right choice is a tenant usage key. For audit events from every organization in the tenant, it is a tenant-wide Compliance API key. An admin API key from the organization admin portal fits neither job, since it reads only the organization where it was created.